**My understanding is that Anthropic pitches Claude Cowork to legal departments as a first reviewer, with lawyers still making the judgment calls. Have I got that straight?**

You have. On the page for its on-demand webinar "Claude for Legal teams," Anthropic describes where Claude Cowork fits in a legal workflow as "handling the first-pass review so your team's time goes to the calls that actually need a lawyer." In that framing, Cowork takes the initial read-through, and the legal team spends its hours on the decisions that require a lawyer. This is Anthropic's own account of the product's role, and it is one of the topics that the webinar promises to cover.